**Decision guide: delete, archive or redact in the Memory Stores API**

The Memory Stores API, documented among the beta endpoints of the Claude API reference on platform.claude.com, covers memory stores, memories and memory versions under the base path `/v1/memory_stores`. Delete, archive and redact are separate operations there, and the resource being acted on narrows the choice.

*Is the target a whole memory store?* Two distinct operations apply. Deleting uses the DELETE method on the store's path. Archiving uses POST on the same path with `/archive` added.

```
DELETE /v1/memory_stores/{memory_store_id}
POST   /v1/memory_stores/{memory_store_id}/archive
```

*Is the target one memory inside a store?* The operation is delete, sent to the memory's own path. That path also serves retrieval with GET and updates with POST, so the method decides what happens.

```
DELETE /v1/memory_stores/{memory_store_id}/memories/{memory_id}
```

*Is the target one memory version?* The operation is redact, a POST to the version's path ending in `/redact`.

```
POST /v1/memory_stores/{memory_store_id}/memory_versions/{memory_version_id}/redact
```

Each of these verbs has its own reach in the reference. Delete is listed for stores and for memories, archive is listed for stores, and redact is listed for memory versions. The form of the request differs too: a deletion is expressed by the HTTP method DELETE, whereas archiving and redacting are POST requests whose action is named by the last segment of the path.